**Did anything in Claude Code 2.1.277 affect start-up for `claude -p`? I call it from shell scripts all day, so small things add up.**

Two changes apply. For SDK and headless (`-p`) use, session start-up was improved so that the first turn no longer waits on the per-directory CLAUDE.md lookup.

The release also removed the background Haiku auto-title request from `claude -p` runs. That removal has a condition: it covers runs launched outside an SDK or IDE. Calls made straight from a shell script, with no SDK or IDE launching them, fit that description, so both changes reach your case.